Three routes are listed for a web integration with Zoom Contact Center: building a Contact Center App within the Zoom client, embedding into an external website, or using Smart Embed. Each route is paired with its own tooling, such as the Zoom Apps SDK for the in-client app. This three-way breakdown appears under the heading "Integration Modes" in contact-center/web, a skill of the partner-built Zoom plugin in Anthropic's knowledge-work-plugins GitHub repository.